**`gpg --show-keys` on the Claude Code apt key**

`gpg --show-keys` confirms that the Claude Code apt signing key downloaded and belongs to Anthropic. Run it on Debian or Ubuntu before registering the repository:

```bash
gpg --show-keys /etc/apt/keyrings/claude-code.asc
```

Exactly one fingerprint should appear: `31DDDE24DDFAB679F42D7BD2BAA929FF1A7ECACE`. The check also catches a failed download early. Without a successfully downloaded key, `apt update` fails later with the error `NO_PUBKEY BAA929FF1A7ECACE`.